The README of the TRES Finance plugin for Claude Code states that the plugin collects "no usage telemetry". According to it, the plugin does not track which skills are invoked, which MCP tools are called, or the user's identity, and it sends no analytics events. The README adds that usage analytics may be reintroduced in a future release as an explicit opt-in, and that this would be disclosed in the README and in the plugin description before it ships.